The controller at a design agency notices that the Claude bill jumped although nobody was hired, and learns that one team had an unusually busy month. He had assumed each team drew on its own allowance. On Claude Enterprise, consumption drives the bill, not just headcount, and the consumption pool is organization-wide. One group's heavy month therefore draws from everyone's pool. Whether a single group can actually run the pool down depends on the spend caps, the spending ceilings that the organization sets. Claude Enterprise has three cap levels, none of them is mandatory, and any level left uncapped is simply unlimited. To keep a busy team from draining the shared pool, he needs to check which levels currently have a cap and set one where a ceiling is wanted.